**My runs of the Claude Cookbook latency recipe throw no errors, so rate limits can't be affecting my timings. Correct?**

A clean run doesn't rule them out. In "Multi-agent teams under latency pressure and budgets", up to five agents call the Claude API at once: the lead and as many as four helpers. On a lower rate-limit tier, the automatic retries in the Anthropic Python SDK show up as extra wall-clock time rather than as errors. A run can finish without a single failure and still be slower because of those retries.

Since elapsed time is what this recipe is trying to reduce, headroom on your rate limits is one of its prerequisites.